# Working agreement between the agent team and the infrastructure team

**Subject.** Both teams support an agent that uses the browser toolset, a beta feature of the Anthropic Python and TypeScript SDKs. The driver is the code that operates the browser for Claude.

**1. Reason for this agreement.** Claude chooses its next action from the pages it reads. A page or injected text can attempt to reach internal services, take files from the host, or cause actions with real effects. The driver runs only against a throwaway browser until all six items below are complete.

**2. Items the agent team configures and the SDK applies.**
- A URL policy (`url_policy` or `urlPolicy`) that refuses every `navigate` URL the task doesn't need. When the option is missing, neither the SDK nor the Claude API filters URLs.
- Confinement of uploads and downloads, or uploads left off.
- A `confirm` callable that gates consequential members.

**3. Item the agent team builds into the driver.**
- Request interception that applies the same rules as the URL policy. Clicked links, submitted forms, redirects, and requests a page makes on its own are visible only to the driver.

**4. Items the infrastructure team provides.**
- Egress policy on the container, so the network blocks what no URL check can see.
- A dedicated container or VM for the browser host in each session.

**5. Shared understandings.** The SDK doesn't supply the items in clauses 3 and 4. The URL policy checks `navigate` URLs only and must not be counted as a network control. The agent team is responsible for making the policy ready for production, and it treats hostnames and URLs taken from page content as values an attacker can choose.